Before an Android app joins a Zoom meeting as an attendee, two things come first: a short-lived SDK signature or JWT made by the backend, and then SDK initialization in the app, with the init callback checked for success. The join itself follows, using the normalized meeting number and passcode. This ordering is the "Join (attendee)" flow of the Android Join/Start Pattern, in the Meeting SDK skill of the Zoom plugin in anthropics/knowledge-work-plugins.